A `system` or `tools` change in a deploy is an edit for every Claude API conversation still in flight, even when it does nothing more than move content out of those fields. The safe rollout sends the new bytes to new conversations only and keeps replaying the stored bytes to existing ones. If the harness cannot do that, each in-flight conversation takes one cold prompt cache miss and, where the preserved-thinking check (which ties thinking blocks to their conversation) is enforced, is rejected until its thinking blocks are dropped.